Each seasonal campaign at a greeting-card startup gets its own space in Claude Platform on AWS, the Anthropic-run Claude API accessed through AWS. A developer is writing a nightly job to find finished campaigns and retire them. His shared request helper insists on an ID header for every call, and he doesn't know what to put there when asking for the whole list.

He can leave it out. Those spaces are workspaces, and the Admin API workspace endpoints don't require the `anthropic-workspace-id` header that inference and resource requests carry. They find their target in one of two ways:

- **Create and list** act on the organization.
- **Get, update, and archive** take the workspace ID, such as `wrkspc_01AbCdEf23GhIj`, in the URL path.

The job lists the organization's workspaces, picks the finished ones, and calls archive with each ID in the path.